**CLAUDE.md and subagent delegation in Claude Code**

CLAUDE.md is the file where a Claude Code project sets its rules for when Claude should reach for subagents, which are isolated Claude instances with their own context windows. Custom subagents define who the specialists are, and CLAUDE.md defines when to use them. Claude reads CLAUDE.md at the start of every conversation, so a delegation policy written there stays consistent across sessions and teammates, and nobody needs to remember to ask for it.